**The `capabilities` object of a two-way Claude Code channel**

The `capabilities` object passed to the MCP `Server` constructor has two levels in a two-way Claude Code channel with permission relay. Its `experimental` key holds both channel capabilities, `claude/channel` and `claude/channel/permission`, each set to an empty object. Its `tools` key is a sibling of `experimental`, at the top level. A two-way channel is an MCP server that pushes events into a session and also exposes a reply tool, and permission relay forwards tool approval prompts to it. Channels are in research preview; Team and Enterprise organizations need them explicitly enabled.

```ts
capabilities: { experimental: { 'claude/channel': {}, 'claude/channel/permission': {} }, tools: {} }
```